**Can I count client timeouts separately from connection failures?**

If you want a metric for the times a Claude API SDK gave up waiting (a client timeout), the answer depends on the language. Ruby gives the event a class, `APITimeoutError`. Rust gives it two patterns: `CallError::Timeout(error)` for a failed call and `StreamError::Timeout(error)` in mid-stream. Three other SDKs report timeouts together with connection failures. Java throws `AnthropicIoException` for both, PHP throws `APIConnectionException` for both, and Go returns an `err` that is not `nil` and is not a `*anthropic.Error`.